`deleted_at` marks a chat that a user removed in claude.ai. Anthropic's Compliance API continues to list such a chat with the field populated, but it does not include the chat's content any longer. An integration can therefore learn that the chat existed and was deleted, though it cannot read what the chat contained. Keeping that content requires exporting it to a separate archive before the deletion occurs.